**Q: My plan is to script key rotation in Go: create a fresh organization API key with `client.Organization.APIKeys`, then delete the old one. What are those two methods called?**

Neither exists on that resource. In the Anthropic Go SDK (anthropic-sdk-go), `client.Organization.APIKeys` has three methods, and New and Delete are not among them. `Get` reads one key with GET /v1/organizations/api_keys/{api_key_id}. `Update` changes one key with POST on that same path and takes an `anthropic.OrganizationAPIKeyUpdateParams` body. `List` calls GET /v1/organizations/api_keys and takes an `anthropic.OrganizationAPIKeyListParams` query. Both `Get` and `Update` return `*anthropic.APIKey` and an error.

```go
// client is your SDK client, apiKeyID is a string
key, err := client.Organization.APIKeys.Get(ctx, apiKeyID)

// body is an anthropic.OrganizationAPIKeyUpdateParams
updated, err := client.Organization.APIKeys.Update(ctx, apiKeyID, body)

// query is an anthropic.OrganizationAPIKeyListParams
page, err := client.Organization.APIKeys.List(ctx, query)
```